Claude Fable 5.2 and Claude Opus 5.6 share one availability pattern for preserved thinking, the feature that determines which thinking blocks from earlier turns a model can use. Both have it on the Claude API, Claude Platform on AWS, Amazon Bedrock (bedrock-runtime), Microsoft Foundry (hosted on Anthropic), and the two Claude Models on Google Cloud offerings. The exceptions are Amazon Bedrock, as distinct from bedrock-runtime, and Microsoft Foundry (hosted on Azure), where neither model is listed with it.